**We gave our token script the maximum 600-second timeout, yet it still times out quickly when someone's credential dies in the middle of a conversation. What's going on?**

A second, tighter limit applies in that situation. When Claude Desktop on 3P re-runs your credential helper (the executable that prints an inference token) to recover a session mid-turn, it sets `CLAUDE_HELPER_CONTEXT=mid-session-refresh` and caps the timeout at 20 seconds, on top of `inferenceCredentialHelperTimeoutSec`. The cap exists so that a slow helper can't stall the turn the user is waiting on.

Design the helper's silent path, such as returning a cached token or using a refresh-token grant, to finish comfortably inside those 20 seconds. If the silent path fails, exit non-zero rather than waiting for user input.